# Troubleshooting: Claude Code login problems on a Mac

**A Console login fails over SSH.** Claude Code on macOS normally saves credentials in the encrypted macOS Keychain, and a Keychain that is locked in an SSH session rejects the write. A Claude Console login that creates an API key can't complete in that state and keeps failing until the Keychain is writable.

**A credentials file appeared in `~/.claude`.** This is the fallback for a rejected Keychain write. Claude Code put the login in `~/.claude/.credentials.json` with file mode `0600`, as it does on Linux.

**Two terminals on the same Mac see different logins.** Compare the `CLAUDE_CONFIG_DIR` environment variable in each. Claude Code keys the Keychain entry to that directory, so a session with another value reads another entry. The fallback `.credentials.json` also moves under that directory when the variable is set.

**You suspect the claude.ai login is close to its end.** Ask from the shell:

```bash
claude auth status --text
```

Claude Code v2.1.318 or later includes a line beginning with `Sign-in`:

```text
Sign-in ends: between 2026-11-20 and 2026-11-23 (2026-11-23T17:04:11.000Z)
```

Sign in again in the browser before the earlier date, using `/login` or `claude auth login`. When the line reads `any day now` or `may have ended`, sign in immediately. Daily use is no protection here, since working in Claude Code doesn't extend the login.

**No `Sign-in` line is printed.** On v2.1.318 or later, the line is left out when the credential is something other than a claude.ai login, or when no end date is known.